**Q: My command-sourced plugin produced new output, yet my Claude Code session stayed on the old version. How do I get the new one?**

For a plugin with a `command` source, Claude Code hashes what the command produced. When that hash has changed, it installs the result as a new version and normally reloads it in the running interactive session. The exception is when reloading would invalidate the session's prompt cache. In that case the session holds on to the old version until you force the reload:

```
/reload-plugins --force
```

If the hashed output is unchanged, there is no new version to install, so confirm that the command's output really differs.